**Briefing: the List Academy Enrollments endpoint in the Claude API**

The Claude API has an endpoint for reading how an organization's members are progressing in Claude Academy courses. It is named List Academy Enrollments, and its documentation appears on the "Academy" page of the API's organization reference at platform.claude.com.

The request uses the HTTP method GET and the following path:

```
GET /v1/organizations/academy/enrollments
```

Calling it lists the Academy Enrollments of the organization's members. An Academy Enrollment is the item that makes up this list, and each one shows a member's progress in one Claude Academy course.

Three points describe the endpoint:

- **Request:** The method is GET, and the path is `/v1/organizations/academy/enrollments`.
- **Scope:** The enrollments listed are those that belong to members of the organization.
- **Unit:** A single Academy Enrollment pairs one member with one course and reports that member's progress in it.

The segments of the path match this description. After the `/v1` prefix, `organizations` corresponds to the organization whose members are covered, `academy` corresponds to Claude Academy, and `enrollments` names the items that the call lists.